**Q: I already use the Claude app with my work email. Now I want to try the API. Do I need a second email address to sign up for the developer side?**

No, your work email can serve for both. Anthropic allows one person to hold a Claude account and a Claude Console account together, and both can be registered under the same address. The Claude account is the one on a free, Pro, Max, Team, or Enterprise plan. The Console account is the one that gives you access to the Claude API. Keep in mind that sharing an email address leaves you with two accounts, and they operate independently of each other.